**Advisor (Claude Managed Agents, beta)**

An advisor in Claude Managed Agents is something the agent consults mid-turn. Using one is a separate design choice and does not count as an extra pass over the answer. The distinction matters for agents that answer one question at a time, which should avoid checker subagents and client-side second passes because those multiply the cost of every answer. That guidance does not rule an advisor out; the decision to add one is made independently.